Forty delivery vans, one mileage-lookup tool: the developer of a Java fleet-cost service wants code that Claude runs to be able to call that tool. Programmatic tool calling on the Claude API covers this case. It is non-beta in the Java SDK, so `client.messages()` is the path, and the types involved are `CodeExecutionTool20260120`, `Tool` and `ContentBlockParam`.

Two builder calls carry the feature. The first goes on the mileage `Tool` and names code execution as an allowed caller:

```java
.addAllowedCaller(Tool.AllowedCaller.CODE_EXECUTION_20260120)
```

The constant's date, 20260120, is the same one that appears in `CodeExecutionTool20260120`. The second call goes on the next request and passes along the id of the container from the earlier response:

```java
.container(response.container().get().id())
```